**What's deal-debrief in commercial-legal?**

deal-debrief is one of three scheduled agents in the Commercial Counsel plugin from Anthropic's claude-for-legal repository. By default it runs weekly, on Monday, without anyone invoking a command.

The agent checks recently signed agreements for playbook deviations, meaning places where the signed terms depart from the team's playbook positions. It then prompts the attorney to log context about those deviations while memory is fresh. Another agent in the plugin, playbook-monitor, is triggered after each deal-debrief.